A data engineer, Rafael, loops over hundreds of lookups against a vendor's MCP server. When the vendor starts turning him away for calling too often, his script sleeps a guessed sixty seconds. The MCP Inspector CLI passes along the server's own guidance. Exit code `11` means the server answered HTTP 429, and the error envelope (the single JSON line on stderr) has the `code` `rate_limited`.

That envelope also carries `method`. When the server sent a `Retry-After` header that parses, it adds `retryAfter`, the header as sent, and `retryAfterMs`. Rafael reads the wait like this:

```bash
mcp-inspector --cli https://api.example.com/mcp --transport http \
  --method tools/list 2>&1 | tail -1 | jq .error.retryAfterMs
```

He keeps a fallback delay for 429 responses that come with no parseable header.